# Planning an afternoon: one Google Cloud Storage customer, start to activation

An Organization Admin on Claude Platform has a working session booked with a customer who will hold their own Google Cloud Storage bucket for Enterprise Frontier Safeguards (EFS). The beta conversation with the Anthropic account team is already done. The admin uses the Admin API and plans four blocks.

**Block 1: register.** The admin sends `POST /v1/organizations/external_storage` with the customer's `user_profile_id`, which can't be added later. The request matches the Amazon S3 one except for `provider_config`, which holds the `gcp` configuration in place of the `aws` one. Java and PHP call that field `providerConfig`, while C# and Go call it `ProviderConfig`.

**Block 2: collect and send.** Even after an API registration, the Terraform file and commands come from the Claude Console. The customer's packet has the Cloud Storage setup steps, the Terraform file, and two `terraform` commands that carry their user profile ID.

**Block 3: the customer runs the setup.** They do only the Google Cloud steps, with the file and commands that they were given. The admin stays reachable, since the remaining steps belong to the organization and the customer brings failures there.

**Block 4: wait, then activate.** After the customer confirms that the setup ran, the admin lets 10 minutes pass for the grants to take effect. A confirmation at 14:40 means activation from 14:50, done the same way as for the organization's own bucket. On the Console route, **Test setup** would take that slot.

An Amazon S3 session has no such wait in its steps, and the Amazon S3 setup files can be read to review the file first.